**Does the advice about "multiple execution environments" apply to me? My `tools` list has a shell tool that runs on our side plus web search, nothing else.**

It applies, and your combination is one where it matters especially. On the Claude API, web search and web fetch enable code execution automatically. That gives the request Anthropic's sandboxed container in addition to your client-side shell, even though you never added the code execution tool.

Claude has to tell that second environment apart from the first, so give it system prompt instructions. State that variables, files and state do not persist between environments, that the sandbox is for general-purpose computation, that your shell tool is for the user's local system, files or data, and that results must be included explicitly in later tool calls.